Code that Claude generates can be given a security review by a plugin built for that purpose. The plugin looks for potential vulnerabilities in what Claude writes and warns the user about them. It is named Security Guidance, and it appears among the plugins in the Claude marketplace at the address claude.com/marketplace/plugins/security-guidance.